**Q: I'm new to Claude Code plugins and keep seeing the word "hooks." What are they, and why would I want one?**

A: The hook-development skill in Anthropic's plugin-dev toolkit defines hooks as event-driven automation scripts that execute in response to Claude Code events. An event is a moment in a session, such as a tool being about to run or the session beginning, and a hook attached to that event runs when it happens. The skill names four purposes for hooks: validating operations, enforcing policies, adding context, and integrating external tools into workflows. For example, a hook on the PreToolUse event can validate a tool call before it executes, and a hook on the SessionStart event can load project context.